A solo developer sketching a competitor-tracking tool has drawn five specialized agents on a whiteboard and wants the smallest version that is still worth building. In Claude Managed Agents (beta API), the cheapest useful shape of a multi-agent team has two models. The frontier orchestrator has no tools of its own, only a `multiagent` block listing the worker. The cheap worker is scoped to the web tools, so only workers touch the open web and the orchestrator synthesizes their findings. The Claude Cookbook example pairs a Fable orchestrator with Sonnet workers and prices them as `claude-fable-5-1` and `claude-sonnet-5-5`. This Python toolset value enables web search and fetch and nothing else:

```python
tools=[{
    "type": "agent_toolset_20260401",
    "default_config": {"enabled": False},
    "configs": [
        {"name": "web_search", "enabled": True},
        {"name": "web_fetch", "enabled": True},
    ],
}]
```

Specialist worker types with scoped toolsets can come later.